Marcus manages data infrastructure at a private markets firm. A deal team keeps asking why their agent cannot look up portfolio-company numbers when any associate can open the dashboard and read them. Anthropic's guide "The AI investment firm" names the underlying problem: most systems of record were built for a person looking at a screen. The guide says data teams now make these systems available to agents as tools. Its list covers tick stores, the security master, positions, the deal pipeline, portfolio-company metrics, and data warehouses. Access to these tools is set by team and business unit. For Marcus, that means exposing the portfolio-company metrics as a tool, then deciding which teams and business units may reach it.